**The Claude API refused a thread in the middle of my Python `tool_runner` loop, yet the agent finished normally. Later requests had no `thread` field. Bug?**

That is the intended fallback. In SDK releases with the message thread helper, on platforms that support threads, the beta tool runner works on a message thread (a beta Messages API feature) by default, and that thread uses `continue_unthreaded`.

When the API answers with `thread_unsupported_request`, the runner handles the error itself. It re-sends the same turn without `thread`, and every later turn goes without it too, which matches what you saw. The standalone thread helper differs here: it passes that error to your code unless you created it with `continue_unthreaded`.